**Q: I'm new to Anthropic's skills repository and noticed a file called sunset-boulevard.md. What is it supposed to be?**

That file defines Sunset Boulevard, one of the themes in the theme-factory skill. Its full path in Anthropic's anthropics/skills GitHub repository is `skills/theme-factory/themes/sunset-boulevard.md`. A skill is a folder of instructions, scripts and resources that Claude loads dynamically to improve performance on specialized tasks.

The file describes Sunset Boulevard as "a warm and vibrant theme inspired by golden hour sunsets, perfect for energetic and creative presentations." Below that description, it lists a four-color palette, one font for headers, another for body text and the kinds of content the theme fits best.